**Finding a document's project and other metadata in the Claude Compliance API**

To learn which project a document belongs to, a caller of the Claude Compliance API reads `claude_project_id` from the project document `/metadata` endpoint. Seven more fields accompany it: `id` for the document identifier, `created_at` for the creation timestamp, `filename`, `md5` for a hash of the content, `mime_type`, `size_bytes`, and `user` for the creator. Together these eight fields form the object called `DocumentMetadataResponse`.